**Keeping transient errors out of speed comparisons**

A variant that happened to meet more transient errors during a Claude API eval will seem slow if the timer spans everything the runner did. Repeated attempts, the sleeps between them, waiting locally for a semaphore slot and processing after the response all belong to the harness, not the model. Measuring just the last request, the one that succeeded, removes that bias. This narrower number is model latency, while the end-to-end figure can be stored apart as total wall-clock time.